Taking over a territory from a retiring colleague, Ruben, who sells agricultural equipment, needs to piece together what was discussed with a large farm cooperative. Some of it happened in writing and some in conversation. The company's CRM (customer relationship management system) is Attio, and Ruben wants to know whether he can look through both kinds of history from Claude.

The Attio integration for Claude includes three tools on each side, according to its Claude marketplace listing. For emails there are get-email-content, search-emails-by-metadata and semantic-search-emails. For calls and meetings there are get-call-recording, search-call-recordings-by-metadata and search-meetings.

Each group pairs two search tools with one retrieval tool, get-email-content for emails and get-call-recording for recordings. The listing also says users can access transcripts and surface key insights. Ruben adds the integration with the "Add to Claude" button on the Attio listing.